**Q: Is there any consequence if an MCP SDK just ignores spec deprecations and never flags them?**

For a Tier 1 SDK, yes. SEP-2596 (Final, created 2026-04-17) makes the obligations to surface Deprecated Model Context Protocol features conformance criteria for Tier 1 status in the SDK Tiering System of SEP-1730. There are two obligations, which apply once the deprecating revision is released as Current: the SDK MUST mark the corresponding API deprecated with its language's native mechanism in its next release, and it SHOULD emit a runtime warning when the feature is exercised.

A Tier 1 SDK that persistently fails to surface a Deprecated feature is subject to the Tier Relegation Process in SEP-1730.